A spreadsheet at a solar-installation company records every worker credential that the team has shut off. After restoring a database backup of self-hosted Claude Managed Agents, the team needs to compare that list with what the server now accepts, because environment keys revoked after the backup work again.

The audit starts with `ant beta:environments list`, which gives the environment IDs. For each ID, list the keys from the old archive's top directory:

```bash
echo "$ANTHROPIC_API_KEY" | ./cma-server-admin list-keys \
  -base-url http://127.0.0.1:8400 -env env_01595EKxaaTTGwwY3kyXdtbs \
  -key-file - -all
```

Every key that the team had revoked must be revoked once more. Pass its `etok_...` ID as `-key-id`:

```bash
echo "$ANTHROPIC_API_KEY" | ./cma-server-admin revoke-key \
  -base-url http://127.0.0.1:8400 -env env_01595EKxaaTTGwwY3kyXdtbs \
  -key-id etok_01AbCdEfGhIjKlMnOpQrStUv -key-file -
```

Repeat both steps until all environments are covered.